Claude's pooled budgets, the Enterprise feature that gives a group one shared monthly amount, include a way for members to ask for more. Anyone who hits a limit can make that request from inside Claude, and it goes to admins. A member reaches a limit when their own limit runs out or when every pooled budget they can use is used up.